Creating a secondary calendar in Zoom maps to `calendar:write:calendar` or `calendar:write:calendar:admin`, and the other calendar-level operations follow the same two-form pattern. Fetching a specified calendar is `calendar:read:calendar`, updating it is `calendar:update:calendar`, and deleting a calendar owned by a user is `calendar:delete:calendar`, each with an optional `:admin` ending. Those four endpoints make up the `calendars` table under Zoom Calendar in the Zoom plugin's `granular-scopes.md`, in the anthropics/knowledge-work-plugins repository.